`pptx`, `xlsx`, `docx` and `pdf` are the `skill_id` values of the pre-built Agent Skills on the Claude API. These are Skills that Anthropic provides for common document tasks, covering PowerPoint, Excel, Word and PDF respectively. To use one in a Messages API request, list its `type` and `skill_id` in `container.skills` and include the code execution tool.